**I typed `/ship` in Claude Code and got `Nothing started. A custom /ship isn't loaded`. If I just type it again, will my own command run this time?**

No. Typing the same line again runs Claude Code's built-in `/ship`, the command that opens a pull request or merge request and keeps working on it, so repeat the line only if that is what you want. The message appears because a custom skill or command uses a name that the built-in commands reserve, and the custom one isn't loaded. To run the custom command, rename it and then restart Claude Code. The same message exists for `/steward` and works the same way: a second try starts the built-in `/steward`, while the custom one needs a new name and a restart.